Months after a car rental company dropped its Claude-powered fleet assistant, an operations engineer notices that the software linking Claude to the fleet servers is still up. Nobody has used it, and he would like to clear it out by himself this afternoon.

What he found is the tunnel stack of an MCP tunnel in Claude Enterprise. Until the tunnel is removed, that stack goes on running, and the tunnel's tokens and certificate authority (CA) stay on the cluster or host.

The removal is permanent, and the work falls to two roles. An Owner (Owner or Primary Owner) acts in claude.ai, removing the custom connectors that point at the tunnel domain and archiving the tunnel. The engineer runs the commands that stop the stack and delete the stored credentials, and he repeats them on every install of the stack.